# Before you deploy: settle these Case bucket decisions first

The Case bucket is the customer-owned storage where Enterprise Frontier Safeguards on Claude Platform delivers Safety Cases (requests to investigate messages) and Safety Notices, and where your team writes responses. The setup file leaves little room for changes after deployment, so work through this list beforehand.

- [ ] **Terms are understood.** The feature is in beta. Its availability falls under your agreement with Anthropic, for instance the Internal use only terms, the Commercial Terms of Service and the Service Specific Terms.

- [ ] **Retention is chosen.** On Amazon S3, Safety Cases, Safety Notices and responses last 2,555 days by default. To hold them longer, set the value at deployment. The name depends on the tool: CloudFormation uses `ReviewExpiryDays` and Terraform uses `review_expiry_days`. The same number caps how long such a file lingers as a noncurrent version after it expires, is replaced or is deleted.

- [ ] **Nobody will edit lifecycle rules by hand.** Removing a required rule causes a failure in **Test setup** or in a later check, and so does adding an expiry rule of your own.

- [ ] **The alert plan doesn't touch the bucket.** Anthropic advises against altering an S3 bucket's own notification settings for this purpose. The setup file asks that the configuration stay as deployed, with `ReviewExpiryDays` as the one exception.

- [ ] **Paths match the provider.** On Google Cloud Storage, a bucket created with the Terraform file from the Claude Console puts every path inside a folder named after your Anthropic organization ID. Alerting there means listing `<organization ID>/review-cases/` and `<organization ID>/review-notices/` on a schedule through the JSON API's `Objects: list` method and alerting on each object that is new.